**Q: A simple "where is this function called?" takes ages in my Claude Opus 4.6 coding agent, and the logs show subagents everywhere. Did I misconfigure something?**

Probably not. Claude Opus 4.6 leans strongly toward subagents, the specialized helpers it can delegate work to, and it might spawn them where a simpler, direct approach would suffice. Code exploration is the typical case: one direct grep call would be faster and sufficient, yet the model delegates the search. The remedy is explicit guidance in your prompt about when subagents are and aren't warranted. Tell Claude Opus 4.6 to use them for parallel tasks, work that needs isolated context, or independent workstreams that share no state, and to work directly on simple tasks, sequential operations, single-file edits, and anything that needs context kept across steps.